An inbox full of mail you don't need to read, unpaid invoices in Stripe, and an upcoming meeting with a company you want background on are all jobs you can hand off in a single typed or spoken message. The inbox gets cleared out, reminder emails are drafted for your approval, and a brief on the company is assembled ahead of the meeting. These are typical requests for Claude Duet, the research preview of Claude available by invitation on Pro, Max, and Ultra plans. The invoice check relies on the Stripe connector.